Advisor calls are separate sub-inferences, billed at the rates of the advisor model rather than those of the executor model that requested them. This holds for the advisor tool, a beta Claude API feature. Since the rate differs, advisor tokens are left out of the top-level `usage` totals. They are reported only in `usage.iterations[]`, as entries with `type: "advisor_message"`. Entries with `type: "message"` in the same array belong to the executor and are billed at the executor model's rates.